Website Visits and Spark Profile are two conditional sections of the profile in the Common Room plugin's contact-research skill (anthropics/knowledge-work-plugins). Website Visits spans the last 12 weeks and reports a total visit count along with a list of pages visited, provided visit data exists. Spark Profile draws on Spark, one of Common Room's research sources, and appears only when Spark data is non-null. It gives the persona type, a background summary and influence signals.